`s3:PutObject` on `review-responses/*` and `kms:GenerateDataKey` on the bucket's key let a reviewer write response files to an Amazon S3 Case bucket in Enterprise Frontier Safeguards (beta). A response file is your team's answer to a Safety Case, Anthropic's request to investigate a set of messages. These two permissions come on top of the read permissions: `s3:GetObject` on the prefix, `s3:ListBucket` on the bucket limited by an `s3:prefix` condition, and `kms:Decrypt` on the key.